Tool inputs and tool results count as part of the conversation in self-hosted Claude Managed Agents, so they are included in model calls. Every time the agent needs the model, your server sends the conversation so far, with those inputs and results, to the inference provider. By default that provider is the Claude API. Workers run shell and file tools in sandboxes on your infrastructure, but what goes into a tool and what comes back out is still sent to the provider.